Rafael, a security lead, blocked a claude.ai connector for his developers by listing it among denied MCP servers in Claude Code. His developers also work in cloud sessions and on a self-hosted runner, and he wants to know whether the block reaches those places.

As of Claude Code 2.1.328 it does. Entries in `deniedMcpServers` written in this form:

```
claude.ai <name>
```

now apply to the named connector in cloud sessions and in self-hosted runner sessions too. Here `<name>` stands for the connector's name. Rafael does not need a separate entry for those environments; the existing `claude.ai <name>` entry in `deniedMcpServers` covers the connector there once the sessions run 2.1.328.